The "Fetch GitHub OIDC token" step obtains GitHub's JWT for Workload Identity Federation (WIF) and runs ahead of the script that calls the Claude API. It sends `ACTIONS_ID_TOKEN_REQUEST_TOKEN` as a bearer credential to `ACTIONS_ID_TOKEN_REQUEST_URL`, asks for the audience `https://api.anthropic.com`, and stores the `.value` field in the file named by `ANTHROPIC_IDENTITY_TOKEN_FILE`. The GitHub Actions workflow grants `id-token: write` and `contents: read`.

```yaml
permissions:
  id-token: write
  contents: read
```

```yaml
- name: Fetch GitHub OIDC token
  run: |
    curl -sS -H "Authorization: Bearer $ACTIONS_ID_TOKEN_REQUEST_TOKEN" \
      "$ACTIONS_ID_TOKEN_REQUEST_URL&audience=https://api.anthropic.com" \
      | jq -r .value > "$ANTHROPIC_IDENTITY_TOKEN_FILE"
```